**Q: Our computers get their Claude Desktop configuration from the Enterprise Admin Console. Does order matter if I now want to add `forceLoginOrgUUID` to the desktop policy?**

It does: update the app first, then deploy the key. Every computer that receives its Claude Desktop configuration from the Enterprise Admin Console should be on Claude Desktop v2.37337.0 or later before `forceLoginOrgUUID`, the key that restricts sign-in to your claude.ai organization, arrives in the Claude Desktop policy. Versions older than that ignore the configuration from the Enterprise Admin Console once the key is set. The key by itself requires only v1.2581.0, so in your setup v2.37337.0 is the number to check.